Distrusting partial text, the author of a board-game rules referee wrote a diff routine that merges fragments with the final ruling and watches for replies that restart.

Claude Managed Agents (beta) live previews don't need it. The accumulate-and-reconcile pattern appends each delta to a scratch buffer keyed by `(event_id, index)`, then discards the buffer when the buffered `agent.message` with that `id` arrives.

```json
{"type": "event_start", "event": {"type": "agent.message", "id": "sevt_01abc..."}}
{"type": "event_delta", "event_id": "sevt_01abc...", "delta": {"type": "content_delta", "index": 0, "content": {"type": "text", "text": "Here is the summary"}}}
```

Two guarantees support the pattern. First, deltas joined in arrival order per key form a prefix of `content[index].text` in the buffered event, though not necessarily all of it, because deltas may be shed under load. Second, a connection emits at most one `event_start` per `event_id`, and the buffered event is the last thing it delivers for that `id`. The Python, TypeScript and Go SDKs ship an accumulator helper, and other SDKs require the manual pattern.